**Timeline of a sourcing event in the supplier-quote-request skill**

The supplier-quote-request skill in Anthropic's Claude for Manufacturing plugin builds a request for quote (RFQ) for suppliers. After the buyer releases the RFQ package, the remaining steps often run across several conversations.

**Sending.** The skill drafts the supplier emails and the buyer sends them. A send is recorded only when the buyer says it happened, using the buyer's date, and the first one becomes `rfq_issued_at`. Saying "send them out" produces the drafts and a sentence stating that nothing was sent.

**Waiting (Step 10).** For each supplier the skill keeps the due date, sent status per the buyer, response, and computed days past due. These live in the `## Sourcing events` block on the Open work page, or are printed and marked not saved. Silence is logged as `no response`, never `declined`, and the event stays open until the buyer closes or decides. Chase drafts say nothing about other bids.

**Bids arrive (Step 11).** A PDF, email, spreadsheet or pasted text is read into one supplier bid record, each value with its source. The rule is "map, never normalise". An off-format bid lists every omitted field in `fields_missing`, and a restatement is drafted.

**Comparison (Step 12).** Code computes one table per quantity break over the bid records, accompanied by a figures block. Anything missing reads "not stated", never zero.

**Decision (Step 13).** The skill recommends with reasons for and against, and it never awards. Once the buyer states a decision and their name, the selection record is written with who and when. If a quote triggered the event, the awarded bid passes to the `quote-build` skill as a sourced outside-processing line.